**Two things: where do I see what Claude Code has running behind the scenes, and can I get my terminal back without killing the session?**

Run `/tasks` for the first. It lists the background work of the current Claude Code session, and the list includes subagents (which Claude delegates side tasks to) that have already finished, not just active ones. For the second, `/background` detaches the whole session. The session continues running as a background agent, and your terminal is freed for other work. The difference is scope: `/tasks` shows background work within a session, while `/background` moves the entire session into the background.